Six product lines appear in a bicycle shop owner's report, and he wants each one drawn in its own shade that fits the dashboard he already has. The build-dashboard skill (`/build-dashboard`), part of Anthropic's Data Analyst plugin in the GitHub repository anthropics/knowledge-work-plugins, defines six accent colors for data in its CSS. They are custom properties on `:root`, numbered from `--color-1` to `--color-6`:

```css
--color-1: #4C72B0;
--color-2: #DD8452;
--color-3: #55A868;
--color-4: #C44E52;
--color-5: #8172B3;
--color-6: #937860;
```

In order, the values are #4C72B0, #DD8452, #55A868, #C44E52, #8172B3 and #937860. The stylesheet keeps this group apart from its background, text and status colors. With six lines and six accents, he can assign one color to each product line.